`rest.security` is where SMART on FHIR security is declared in the sample FHIR CapabilityStatement from the `fhir-developer` skill of Anthropic's Claude for Healthcare plugin. It carries the service code `SMART-on-FHIR` and an `oauth-uris` extension, whose nested `authorize` and `token` extensions give their endpoints as `valueUri`:

```json
"security": {
  "service": [{"coding": [{"system": "http://terminology.hl7.org/CodeSystem/restful-security-service", "code": "SMART-on-FHIR"}]}],
  "extension": [{
    "url": "http://fhir-registry.smarthealthit.org/StructureDefinition/oauth-uris",
    "extension": [
      {"url": "authorize", "valueUri": "https://auth.example.org/authorize"},
      {"url": "token", "valueUri": "https://auth.example.org/token"}
    ]
  }]
}
```